When an application needs Claude's answer in a fixed JSON shape, the developer can describe that shape as a JSON schema and include it in the API request. On a supported model, for example `claude-opus-5-6` or `claude-sonnet-5-6`, the response follows that schema, so code can read its fields. On Claude Platform this capability is called structured outputs, and its status on the Claude API is stable.